`using Anthropic;` is the directive that puts `AnthropicClient` in scope for a C# application. `AnthropicClient` is the client class of Anthropic's official C# SDK for the Claude API, and the same `Anthropic` namespace also contains the SDK's top-level options. Request and response types are kept elsewhere: the non-beta ones, such as `MessageCreateParams` and `TextBlock`, need their own import of `Anthropic.Models.Messages`.

```csharp
using Anthropic;                  // AnthropicClient, top-level options
using Anthropic.Models.Messages;  // non-beta request/response types
```